Before switching models in a staff-only lesson-plan helper, a developer at a fitness chain wants evidence that the company's finished setup took effect.

A single request tests the data retention exemption, which the Enterprise Frontier Safeguards (EFS, in beta) application covers on Claude Platform, Claude Platform on AWS, and Claude Models on Google Cloud (Anthropic managed). He sends it to a supported Covered Model, one of the models that require data retention, from a Legacy zero data retention (Legacy ZDR) workspace in an internal use organization. With the exemption, the request succeeds. Without it, the request fails with a data retention error.

A failure has a second possible cause: a model that the exemption doesn't support fails with the same error. He should confirm that the model is supported before concluding that the exemption is missing.